**Q: A colleague told me the CiteLLM connector has just one export tool, for PDFs. Is that all there is on the output side?**

Your colleague is mistaken. The CiteLLM connector for Claude, which cites the page and passage behind answers about PDFs, has three export tools: `citellm_export_pdf`, `citellm_export_report` and `citellm_export_xlsx`. Alongside them are two evidence tools, `citellm_review_evidence` and `citellm_validate_evidence`. The connector also offers two template tools, `citellm_list_templates` and `citellm_save_template`, plus `citellm_usage`. Those eight are part of the 15 tools that CiteLLM lists in the Claude marketplace, and the remaining seven are for handling and reading PDFs.